**Q: Debug log says `another plugin of that name loads first`. My mod's code is fine, so why won't Claude Code run it?**

The problem is a name collision. This refusal means a different enabled plugin has the same name as your mod and holds that name, so Claude Code doesn't load your mod's hooks module. As a result, nothing the mod adds appears: no command, no drawing, and no change in behavior.

In the debug log, the text comes after `hooks module`, your mod's name, and `not loaded:`. To track down the conflict, look among your enabled plugins for one whose name is identical to your mod's.